A Claude project with more collaborators than fit in one response takes several calls to the Claude Compliance API's List project collaborators endpoint. Each response signals through the boolean `has_more` whether records remain beyond the current set and supplies a pagination token, which may be a string or null. Pass the token along unchanged and never try to decode it, because the format can change without notice. The token arrives in the `next_page` field and goes back in the next request's `page` query parameter.